Oluwaseun maintains a small in-house HTTP wrapper that forwards only the headers on an approved list. A teammate wants to fetch a skill's revision history from the Claude API through it, and Oluwaseun needs to know which Anthropic-specific headers to let through.

For List Skill Versions (`GET /v1/skills/{skill_id}/versions`), two such headers are defined: `anthropic-version` and `anthropic-workspace-id`. Each takes a string, and each is optional. A typical direct call to the Claude API sends the first one next to the credentials:

```bash
curl https://api.anthropic.com/v1/skills/$SKILL_ID/versions \
    -H 'anthropic-version: 2026-10-21' \
    -H "Authorization: Bearer $ANTHROPIC_API_KEY"
```

The example call for Claude Platform on AWS also sends the second, as `anthropic-workspace-id: $ANTHROPIC_AWS_WORKSPACE_ID`. Oluwaseun adds both names to the wrapper's list, alongside `Authorization`, and marks neither of the two as mandatory.